**The host list doesn't stop a web fetch**

Jun is testing network limits for his data team. The team's `cli` policy in Claude apps gateway, the self-hosted service that serves policy to Claude Desktop, yields an egress allowlist of a few hosts. He has set `parentSettingsBehavior: "merge"`, the opt-in that lets Claude Code accept the settings Claude Desktop passes at startup. In a Code tab session he asks Claude to fetch a page from an unlisted site, and the allowlist doesn't block it.

Nothing is misconfigured. With the opt-in, the allowlist in a Code tab session under a `cli` policy treats the two kinds of traffic differently. It limits shell commands where the sandbox runs. For the `WebFetch` tool, it allows the listed hosts and leaves other hosts unblocked.

Jun records the allowlist as a restriction on sandboxed shell commands, and not as a block on `WebFetch` to unlisted hosts.